**Now that tool execution happens on our servers, does that also settle how our private MCP servers get reached? I assumed self-hosting took care of both.**

It settles only the first question. Claude Managed Agents (beta) handles the two with independent features:

- A self-hosted sandbox controls where the agent's code runs. Tool calls execute on a worker in your infrastructure instead of in Anthropic's cloud sandboxes.
- An MCP tunnel controls how Anthropic reaches MCP servers in your network.

Because they're independent, choosing one doesn't give you the other, and either can be used alone. When you want both execution and tool access to stay inside your boundary, use a self-hosted sandbox and an MCP tunnel together.